CMEK (customer-managed encryption keys) with Azure Key Vault has prerequisites on the Anthropic side. The feature itself must be turned on for your Anthropic organization. The Compliance API must also be on, and Anthropic must have approved the organization for Access Transparency. Your own role matters as well: Claude Platform requires an Organization Admin, while Claude Enterprise requires an Owner or a Primary Owner.